Which number goes into a pinned session? In Claude Managed Agents, a session can be tied to a specific agent version with `{type: "agent", id, version: N}`, and N is available in two ways. At write time, every `agents.create()` or `agents.update()` response includes `version`, ready to be saved next to the `agent_id`. Later on, a call to `GET /v1/agents/{id}` exposes `.version`, which is the latest version at that moment and may be newer than one saved earlier.